Even a request to shut work down needs budget room in Claude Managed Agents (beta). A developer whose session has hit its spending limit may try to tell the agent to stop its dynamic workflow runs, only to see the `user.message` return 400. The same happens with a message asking the agent to continue them. Raising or removing the budget comes first, and the message follows. The session state behind the refusal is `idle` with `budget_reached`.